A representative works at a firm registered both as an investment adviser and as a broker-dealer, known as a dual registrant. She is about to recommend a product to an individual customer in her brokerage role and asks which rule applies.

The SEC compliance checklist in Anthropic's Claude for Financial Advisors plugin (rules as of July 2026) has a part on broker-dealer activity that includes dual registrants. It points to Reg BI, which covers recommendations to retail customers made in a broker-dealer capacity.

The checklist lists four Reg BI obligations: Disclosure, Care, Conflict of Interest and Compliance. It adds a check that Form CRS has been delivered. Because she is acting in the broker-dealer capacity, her review goes through all four obligations and confirms that delivery.